# Decision guide: annotations and retries for MCP tools

## Which annotations does the tool need?

Annotations tell Claude whether a tool changes data, which lets Claude decide when to ask the person for confirmation. Every tool should have them. In version 2 of the MCP Python SDK they are set with `ToolAnnotations` from `mcp.types`.

| The tool... | Annotations |
|---|---|
| only reads data | `read_only_hint=True` |
| only adds new data | `read_only_hint=False, destructive_hint=False` |
| edits or deletes existing data | `read_only_hint=False, destructive_hint=True` |

With `read_only_hint=False`, Claude may ask the person to confirm each call.

## May Claude retry after a failure?

For tools that change data, a failed call does not prove that nothing happened. An API can save a booking and time out before it replies, and a repeat call then produces a duplicate. For a `book_room` tool the outcomes are:

| What happened | Was anything saved? | Retry? |
|---|---|---|
| No reply | Unknown | No |
| Status 500 or higher | Possibly | No |
| Status 404 (no such room) | No | Yes, with an ID from `find_available_rooms` |

## Both decisions in code

The tool below adds bookings to a fictional API. A caught `httpx2.RequestError` becomes `None`, so one condition covers both uncertain outcomes:

```python
@mcp.tool(
    annotations=ToolAnnotations(
        read_only_hint=False, destructive_hint=False
    ),
)
async def book_room(room_id: int, day: date, hour: int) -> dict[str, Any]:
    """Book a room for one hour. Use an id from find_available_rooms."""
    try:
        response = ...  # use await api.post() to send the booking
    except httpx2.RequestError:  # the API didn't reply
        response = None

    if response is None or response.status_code >= 500:
        raise ToolError(
            "The booking may or may not have gone through. "
            "Do not retry or book another room. Ask the person to check."
        )
```